**Writing entries in an upstream's `groups` list**

Each entry in `groups` on a Claude apps gateway upstream must match, exactly, the value that the identity provider (IdP) sends in the groups claim. `match.groups` reads that same claim. The gateway does not compare the entries with the IdP, so a typo in a group name loads with no warning. The `groups` key on upstreams, which are the gateway's inference destinations, requires Claude Code v2.1.314 or later on every replica.